QUIC tuning advice can turn up among the log lines you scan when an MCP tunnel won't connect. In MCP tunnels on Claude Platform, a research preview feature, those logs come from cloudflared, the component that reaches out to the tunnel edge and the first place to check. One kind of message there only hints at tuning and does not report a fault: the warnings about UDP receive buffer sizes.